**Inherited an eval for a Claude-powered app. It's a single file where each prompt sits next to its expected answer. Can I start optimizing against it as is?**

Split the file first. Hill-climbing means repeating rounds of running the eval, reading failures, changing the app and running again, and the prompts must be separated from the answers before the first of those rounds.

While the two share a file, access to the prompts can also mean access to the answers, for example when the agent's bash or code-execution tool can open that file. After the split, the answers live with the grader only, out of reach of the model under test. Telling the model in a prompt to skip the answer fields doesn't replace this step.